**How to enable the code execution tool and read Bash results (Claude API, Python SDK)**

The code execution tool lets Claude run commands server-side in a sandboxed container.

**1. Declare the tool.** The definition has two fixed fields and takes no further parameters. `type` picks the tool version, and `name` must be `code_execution`.

```python
import anthropic

client = anthropic.Anthropic()
response = client.messages.create(
    model="claude-opus-5-6",
    max_tokens=4096,
    messages=[{"role": "user", "content": "Run ls -la | head -5 and describe the output"}],
    tools=[{"type": "code_execution_20250825", "name": "code_execution"}],
)
```

**2. Expect two sub-tool names.** That single declaration automatically provides `bash_code_execution` for shell commands and `text_editor_code_execution` for viewing, creating, and editing files, code included.

**3. Pair each call with its result.** A shell command shows up as a `server_tool_use` block with an `id` such as `srvtoolu_01B3C4D5E6F7G8H9I0J1K2L3`, the name `bash_code_execution`, and the command text in `input.command`. A `bash_code_execution_tool_result` block follows, and its `tool_use_id` repeats that `id`.

**4. Read the output.** Inside the result block, `content` has type `bash_code_execution_result` and holds `stdout`, `stderr`, `return_code`, and a nested `content` list.

```python
for item in response.content:
    if item.type == "bash_code_execution_tool_result":
        result = item.content
        if result.type == "bash_code_execution_result":
            print(item.tool_use_id, result.return_code, result.stdout, result.stderr)
```

**5. Keep the container if you need it.** When code has run, the response has a top-level `container` object with `id` and `expires_at`. Supplying that `id` as the top-level `container` parameter of a later request continues work in the same container. Without it, the request gets a new one.